How does a paging loop know when to quit? Omar, a graduate student collecting the Claude model list for a lab tool, guesses: he stops when a page holds fewer entries than he asked for.

The Claude API gives a direct answer. The response of List Models (beta, `GET /v1/models`) includes the boolean `has_more`, which indicates whether there are more results in the requested page direction. Omar continues while it is `true` and stops when it is `false`.

The direction matters. When he moves forward by sending the response's `last_id` as the `after_id` query parameter, `has_more` describes what lies further ahead. When he moves backward by sending `first_id` as `before_id`, it describes what lies further behind.

```bash
curl "https://api.anthropic.com/v1/models?limit=10" \
    -H 'anthropic-version: 2026-10-21' \
    -H "Authorization: Bearer $ANTHROPIC_API_KEY" \
  | jq '.has_more'
```